The 3-statement-model skill from Anthropic's anthropics/financial-services repository explains how Claude should handle a template's pre-built formulas. If formulas reference cells that are not yet populated, temporary errors such as #REF! or #DIV/0! are expected until all inputs are complete. When a formula produces an unexpected result, Claude should trace its precedents, the cells it draws on, to identify missing or incorrect inputs. The skill also warns never to delete rows or columns without checking for formula dependencies across all tabs.